An application that saves `file_id` values and reuses them later in Claude Messages API requests can see those requests fail when a referenced upload has passed its end time. The failure shows that the file can no longer be referenced; it does not come with a guarantee of deletion. The mechanism is Files API expiry, and anyone planning data handling around it should first consult "File expiration" in the Files documentation.